**Created a tunnel in the Claude Console, no programmatic access. The token isn't displayed on the page. Was I supposed to save it earlier?**

You fetch it on demand. For a manual Docker Compose install of MCP tunnels on Claude Platform (research preview), open the tunnel detail page and click the eye icon next to **Token**, then use the copy icon. While you're on that page, also copy the **Domain**, which has the form `abcd1234.tunnel.anthropic.com`. Put both into shell variables, since the certificate commands and proxy config use the domain and the `cloudflared` container reads the token:

```bash
export TUNNEL_DOMAIN=YOUR_TUNNEL_DOMAIN_HERE
export TUNNEL_TOKEN='eyJ...'
```

`TUNNEL_TOKEN` has no default in the compose file, so export it again in each new shell and after a reboot.